**JSON and markdown waypoints in the clinical-trial-protocol skill compared**

The clinical-trial-protocol skill in Anthropic's anthropics/healthcare GitHub repository generates clinical trial protocols for medical devices or drugs and stores its analysis data in waypoints, which are files in the `waypoints/` directory. Two formats are used, and they serve different readers.

| | JSON waypoints | Markdown waypoints |
|---|---|---|
| Written by | Steps 0 and 1 | Steps 2, 3 and 4 |
| Content | Structured data | Protocol documents |
| Intended use | Programmatic access | Reading and direct editing by users |
| Noted property | Small (1-15KB), easy to parse and reference | Section files preserved for easier regeneration |

The markdown group has four members. Step 2 writes `02_protocol_foundation.md` with sections 1-6, and Step 3 writes `03_protocol_intervention.md` with sections 7-8. Step 4 writes two files: `04_protocol_operations.md` with sections 9-12, and `02_protocol_draft.md`, the concatenated complete protocol.

What gets retained along the way is governed by a data minimization strategy, under which each step applies "aggressive summarization". Three kinds of material are kept:

- the top results, 5-10 at most;
- key facts and IDs, such as NCT numbers (trial identifiers) and endpoint types;
- a concise rationale of 2-3 sentences.

Three kinds of material are discarded. Raw query results from the MCP (Model Context Protocol) server used for protocol research are dropped because they are not needed after analysis. Lower-ranked search results are dropped as well. The full text of FDA guidance is also removed, and only excerpts and citations from it remain.